**Two Claude betas missing from Bedrock and Vertex AI**

Code that targets Google Cloud Vertex AI or Amazon Bedrock has to do without two beta features that Microsoft Foundry, Claude Platform on AWS and the first-party Claude API provide: the MCP connector and message threads (beta `message-threads-2026-08-12`). A narrower rule applies when a thread is paired with server-side `fallbacks`, because the Claude API is the only platform where that pairing is documented.